**Design note: workspace routing and request logging in a C# service**

Our service calls the Claude API through the C# SDK, authenticates with an API key, and sends a second workspace id for some jobs. It also logs one diagnostic line per call.

**Workspace selection.** We considered setting `ANTHROPIC_WORKSPACE_ID` per deployment and rejected it, because with API key authentication the SDK sends no header for that variable. The service writes `anthropic-workspace-id` itself through `ExtraHeaders`. Jobs for the second workspace use a copy of the main `AnthropicClient` made with `WithOptions`, which leaves the main client's headers as they were.

```csharp
var otherWorkspace = client.WithOptions(options => options with
{
    ExtraHeaders = new Dictionary<string, string> { ["anthropic-workspace-id"] = "wrkspc_other" },
});
```

**Logging.** Calls go through `WithRawResponse`, which exposes the HTTP response. We record the request id from `RequestID` and the remaining request count from a rate limit header. Those headers share the prefix `anthropic-ratelimit-`.

```csharp
using var response = await client.WithRawResponse.Messages.Create(new MessageCreateParams
{
    Model = "claude-opus-5-6",
    MaxTokens = 1024,
    Messages = [new UserMessageParam { Content = "Hello" }],
});

Console.WriteLine(response.RequestID);
if (response.TryGetHeaderValues("anthropic-ratelimit-requests-remaining", out var values))
{
    Console.WriteLine(string.Join(", ", values));
}

Message message = await response.Deserialize();
```

The header line is printed inside the `TryGetHeaderValues` check, so it appears only when the lookup succeeds. Code further downstream receives the deserialized `Message` and does not handle HTTP details.